Sofia, a technical writer on a Mac, keeps switching back to her terminal to see whether Claude Code is waiting for her. Often it has been idle for several minutes.

A hook, which is a shell command that Claude Code runs at a lifecycle event, can raise a desktop alert. The `Notification` event fires when Claude Code sends a notification. She puts this macOS command in `~/.claude/settings.json` and types `/hooks` to confirm that it is listed:

```json
{
  "hooks": {
    "Notification": [
      {
        "matcher": "",
        "hooks": [
          {
            "type": "command",
            "command": "osascript -e 'display notification \"Claude Code needs your attention\" with title \"Claude Code\"'"
          }
        ]
      }
    ]
  }
}
```

`MessageDisplay` marks a different moment: it fires while assistant message text is displayed, so it isn't the event for this alert.